After lowering effort from `high` to `low` to speed up a nightly job, a developer at a furniture retailer finds the product-description agent quitting partway. Some mornings it has listed the categories still to do. On others it has offered to carry on, or halted at a timeout.

Those are the usual forms of early stopping for Claude Fable 5.2 on long, multistep tasks, and they occur more often at `low` and `medium` effort. Anthropic suggests adding its "Finishing work" text to the system prompt, which opens:

```text
# Finishing work
Please avoid stopping while you still owe work the user asked for. Be persistent and do not stop unless needed.
```

The remainder covers working through ordinary obstacles and respecting deliberate blockers. Claude Fable 5.2 asks less often with this text, so keep your own confirmation step for risky or irreversible actions.